An operations analyst keeps a spreadsheet of everything her team has added to Claude, with one row per tool. She has entered the obvious form and submission tools for the team's form builder and wants to check how many rows there should be and which general-purpose ones she may have missed.

The Jotform connector's listing in the Claude marketplace shows 24 tools in total. Six of them do not name a form, a quiz, a submission, an app, a signing document or a code:

```
search
fetch
upload_file
get_teams
api_request
send_feedback
```

The other 18 include `create_form`, `edit_form`, `analyze_submissions`, `create_app` and `generate_qr_code`. She can add the six rows with those exact spellings and confirm that her Jotform count reaches 24. The listing supplies only the names of these tools, so it gives her no descriptions to copy.